The Clear Street Studio connector for Claude includes securities lending among the areas it covers. Through it, a user can check three things: locate orders, available inventory and the easy-to-borrow list. One sample question in the connector's marketplace listing combines two of them: "Is TSLA on the easy-to-borrow list, and what locates do I have open?"